To call `quickdesign_*` tools from any new claude.ai chat without installing QuickDesign's CLI, a one-time setup is enough. It begins at the profile button in the bottom left of claude.ai, then Settings, then Connectors, where "Add custom connector" asks for a URL. Pasting `https://app.quickdesign.io/api/mcp`, keeping OAuth as the default authentication and clicking Add starts the connection to QuickDesign's remote MCP server.